**Worked example: summarizing a coding assistant session**

A developer runs a chat-style coding assistant on the Claude API and wants to control compaction, the compression of a long conversation into a summary, by hand. That points to the Claude Cookbook's session memory compaction recipe (January 2026, Python), which focuses on manual control patterns for conversational applications. Had the project been an agentic workflow needing automatic SDK-based compaction, the Automatic Context Compaction recipe would have been the one to follow.

In the session, the user asked for `get_user` to be renamed to `fetch_user` across the project, rejected one edit and left tests for later. The recipe's `SESSION_MEMORY_PROMPT` directs Claude to work through six questions in `<think>...</think>` tags before it writes any summary. For this session, the answers would cover the following.

1. **Original request, exact phrasing:** "Rename get_user to fetch_user everywhere."
2. **Successes, and failures with their causes:** the rename worked in `api.py`; the edit to `legacy.py` failed because it broke an import.
3. **Corrections or redirections:** the user said, "Don't touch legacy.py."
4. **Active work at the end:** updating calls in `views.py`.
5. **Incomplete or pending tasks:** updating the tests.
6. **Details that must survive compression (IDs, paths, values, names):** `get_user`, `fetch_user`, `api.py`, `legacy.py` and `views.py`.

After the analysis comes the summary. The prompt asks for a structured one that preserves all the information needed to continue work seamlessly, and it says to optimize for the assistant's ability to keep working, not for human readability. The test for the result is whether the assistant can resume in `views.py`, leave `legacy.py` alone and still know that the tests remain.